**When my organization's domain rules and my agent's own domain list disagree in Claude Managed Agents, which one wins?**

Neither overrides the other, because both have to permit the domain. By October 20, 2026, Claude Managed Agents checked two layers for each web tool: the organization's domain restrictions from the **Capabilities** page of the Claude Console, and the `allowed_domains` or `blocked_domains` list on the agent's own tool.

For `web_fetch`, a URL must pass both lists, and that includes a URL reached by a redirect. For `web_search`, the agent receives only the results that both layers allow. So a domain in the agent's `allowed_domains` stays unavailable if the organization blocks it, and a domain the organization allows stays unavailable if it appears in the agent's `blocked_domains`.